**`run_tool`: routing Claude API tool requests in Python**

`run_tool(tool_name, tool_input)` is a routing function that you write to map tool names to their implementations. Each `if` or `elif` branch matches one name and calls the matching Python function with the input unpacked through `**tool_input`. Supporting another tool means adding a branch, and the core conversation loop that calls Claude stays unmodified. `get_current_datetime` and `another_tool` stand for your own tool functions.

```python
def run_tool(tool_name, tool_input):
    if tool_name == "get_current_datetime":
        return get_current_datetime(**tool_input)
    elif tool_name == "another_tool":
        return another_tool(**tool_input)
    # Add more tools as needed
```